The `resources` capability is the declaration by which a Model Context Protocol (MCP) server announces that it supports resources, meaning URI-identified data shared as context for language models. Under the 2026-07-28 specification, any server that supports resources MUST declare it. The example below also turns on the capability's two optional features, `listChanged` and `subscribe`:

```json
{
  "capabilities": {
    "resources": {
      "listChanged": true,
      "subscribe": true
    }
  }
}
```